Yuki works from a rural office with a shaky connection. Sometimes Claude Code's response stops streaming in, the tool retries in a different way, and a long answer arrives cut short.

That retry is the non-streaming fallback, a request Claude Code makes when streaming fails. Version 2.1.83 gave it more room: the token cap rose from 21k to 64k, and the local timeout went from 120s to 300s. The aim was to make fallback requests less likely to be truncated, which is the problem Yuki kept seeing on long replies.

Someone who would rather not have the fallback at all has a switch from the same release. The environment variable `CLAUDE_CODE_DISABLE_NONSTREAMING_FALLBACK` disables the non-streaming fallback when streaming fails.